The firewall around a market-research agent's machine permits only three internal hosts, yet the agent's transcripts show it reading public web pages. The developer, who runs the agent's tools on company servers, suspects a broken firewall rule.

The rule may be fine. In Claude Managed Agents (beta), the web tools, `web_search` and `web_fetch`, run on Anthropic's servers even when the sandbox is self-hosted. The company's firewall therefore does not limit them.

The control that fits is each tool's domain list. The developer sets `allowed_domains` (`allowedDomains` in Java and PHP, `AllowedDomains` in C# and Go) on each web tool. On `web_fetch`, the list holds only the sites the agent needs. On `web_search`, it holds the sites the developer wants results from. The firewall remains the place to limit the self-hosted sandbox's own traffic.